Error handling that watches only HTTP status codes covers one of the two common failures in the Claude API's programmatic tool calling, where scripts in a code execution container (version `code_execution_20260120` or later) call your tools. An HTTP 400 catches the `invalid_request_error` caused by naming, in `tool_choice`, a tool that lacks `"direct"` among its `allowed_callers`. Invalid parameters to the code execution tool have to be found inside the response instead: look for a `code_execution_tool_result` error block and read its `error_code`, which is `invalid_tool_input`.